**Importing a Slack workspace's Claude Tag settings into Terraform**

*Q: I've imported Claude Tag channels before. Is a whole Slack workspace importable too, and where does its ID come from?*

Yes, and the procedure matches the channel one, with two substitutions. The `import` block's `to` is an `anthropic_beta_claude_tag_slack_workspace` address, and its `id` is the workspace's `slws_` ID. You get that ID from List Slack Workspaces in the Claude Tag API.

From there, run `terraform plan` with `-generate-config-out` so Terraform writes a resource block with the stored settings, review it, and run `terraform apply`. The `import` block can be deleted afterward. Importing keeps the workspace's stored settings. It requires Anthropic's Terraform provider and a Claude Enterprise organization, and the API is in beta.